**Unblocking a site for an agent also opens it to the sandbox**

Adding a host to `allowed_hosts` in a Claude Managed Agents cloud environment with `limited` networking does more than let the web tools reach it, because the sandbox gains access to that host too. Developers face this trade-off when an agent's `web_fetch` call fails on a host missing from the list. From October 7, 2026 onward, such a call has come back to the agent as the error result `url_not_allowed`.